**Libraries and Identity & Access permissions for group plugin access on Claude Enterprise**

**Libraries** set to **Can manage** and **Identity & Access** set to **Can view** are the two permissions a custom role needs before its holder can set a plugin's availability for a user group on Claude Enterprise. The role must have both. Owners and Primary Owners can also set availability for a group, without holding such a custom role.